Threads of type `session_thread` carry out a dynamic workflow run in Claude Managed Agents (beta). The server creates them as the workflow needs them, and they use the same ordinary type as other session threads. A client can list them, read them and stream each one, just as it would any child thread. It can't send input to one or interrupt one by its thread ID. To stop a run's threads, the client asks the agent to stop the run.